Federal rules need encoding only once, but state trial courts and individual judges are "where the landmines live." That contrast accompanies an instruction to supply a local-rule table for each court in a litigation portfolio, leaving none out, to the deadline-mapper that turns filing types into candidate deadlines. Both the remark and the instruction come from the adaptation notes in the README of `docket-watcher`, a managed-agent template in Anthropic's anthropics/claude-for-legal repository.